**Terraform apply stops with "do not belong to a permitted customer"**

While you create a Google Cloud Storage bucket for Enterprise Frontier Safeguards (a Claude Platform beta), the Terraform apply can halt with a message such as "One or more users named in the policy do not belong to a permitted customer." That happens when your organization limits IAM grants to its own members and you haven't allowed the accounts that the setup requires. The limit is called domain-restricted sharing. Any Google Cloud organization created on May 3, 2024 or later has it by default, so allow the required accounts in your policies before applying.